When two search results seem to point to the same product, Claude has to decide which to use, and Anthropic's Small Business plugin supplies a rule: take the authorized entry, and if both are authorized, take the one belonging to the business owner. The duplication arises because one connector can be registered twice, once by the owner and once by the plugin as `small-business:<name>`. The build-connector skill's discovery file describes this case for results returned by `ToolSearch`.